A product-description writer for an online furniture shop grabs the first item of each response with `response.content[0].text`. After the switch to Claude Opus 5.6, that line breaks, and the live preview, which streams output, misbehaves too.

Both assume that text comes first. Thinking is on for every Claude Opus 5.6 request, so a Messages API response can open with `thinking` blocks. Code has to choose content blocks by their `type` field instead of their position. In the Python SDK:

```python
response = client.messages.create(
    model="claude-opus-5-6",
    max_tokens=4096,
    messages=[{"role": "user", "content": "Describe an oak bookshelf."}],
)

for block in response.content:
    if block.type == "text":
        print(block.text)
```

The stream handler needs the matching change: it should check each block's type instead of treating the first block as text.